A client listening on a Model Context Protocol (MCP) 2026-07-28 `subscriptions/listen` stream, having requested the `toolsListChanged` filter field, may receive this message:

```json
{"jsonrpc": "2.0", "method": "notifications/tools/list_changed", "params": {"_meta": {"io.modelcontextprotocol/subscriptionId": "listen-1"}}}
```

The key `io.modelcontextprotocol/subscriptionId` inside `_meta` names the subscription, here `listen-1`. The `params` object is optional and follows the `NotificationParams` type, while `jsonrpc` and `method` have the fixed values shown. A message of this shape, announcing that the server's tools have changed, is a `ToolListChangedNotification`.